**Q: I fixed a one-character typo in a tool description. Why did my Claude API request rewrite the cached system prompt and messages, which I never touched?**

Tools come first in the order that the cache reads. The Claude API prompt cache is a byte-exact prefix match over the request, running through tools, then the system prompt, then messages. A change at any position invalidates everything after it, however small the change is. Your typo fix sat in the tools, so the system prompt and all messages behind it stopped matching.

The affected part of the prefix is then written to the cache again instead of read from it. By the same rule, a system prompt edit invalidates the messages that follow it.